# How to extend what Claude Tag can reach from a Slack channel

These steps are for an admin whose Claude Tag channel sessions run in an Anthropic-hosted environment.

1. **Pick the scope.** You can apply connectors, repositories and plugins to one channel, to its workspace, or to all of Slack, either directly or through a bundle. You configure access once, and everyone in the scope can use it immediately. What Claude can do doesn't vary with who asks, so the scope determines who benefits. Access applied only to `#platform-eng` lets a request do more there than in a general channel.

2. **Read the thread when a request fails.** Requests from the session sandbox cross Agent Proxy, which looks for permission in three places: the allowed websites on a credential, an allowed domain entry, and the environment's network access setting. A host that none of the three allows is blocked, and Claude states its name in the Slack thread. Use that name for the next step.

3. **Allow the host.** Give the channel an environment that allows it. For requests that pass through Agent Proxy, such as a `curl` command Claude runs, adding a domain entry is an alternative. Pages opened with Claude's built-in fetch tool follow the environment's network access setting, so only the environment change helps with those.

4. **Check any method or path limits.** Limiting a domain entry removes the environment's network access for that domain's Agent Proxy requests. If you allow only `GET` on `example.com`, `POST` is blocked there even when the environment allows everything. Limits on a `*` entry leave the environment's access in effect.